# Briefing for New Contributors to anthropic-sdk-go

The GitHub repository anthropics/anthropic-sdk-go holds the Anthropic SDK for Go, which Go applications use to access the Claude API. Its CONTRIBUTING.md sets out terms and conventions that a first-time contributor should know.

**License.** Contributing carries an agreement. According to CONTRIBUTING.md, anyone who contributes to the repository agrees that their contributions are licensed under the Apache License, Version 2.0, and it refers readers to the `LICENSE` file.

**Code style.** Formatting follows gofmt, the standard code formatter for Go. Contributors apply it by running a script from the repository:

```sh
$ ./scripts/format
```

**Documentation.** The SDK's documentation is found at platform.claude.com/docs/en/api/sdks/go. The way to suggest a change to it is to open an issue.

**Generated code.** A code generator produces most of the SDK. Hand edits are kept between generations, although they may lead to merge conflicts with the generator's own changes.

**Tests.** For most tests, a mock server must be set up against the OpenAPI spec. The repository uses steady, from github.com/dgellow/steady, for this purpose. The script `./scripts/mock` sets up the server, and `./scripts/test` runs the tests.